**Account-level channel member endpoints in the Zoom Team Chat API**

`/chat/users/{userId}/channels/{channelId}/members` is the member path under the Chat Channels (Account-level) tag of the Zoom Team Chat API. GET lists the channel's members, POST invites members and DELETE batch removes them. Adding `{identifier}` to the path lets DELETE remove a single member. The Zoom plugin's Team Chat reference in anthropics/knowledge-work-plugins gives these operation IDs:

```
GET    /chat/users/{userId}/channels/{channelId}/members                listChannelMembers
POST   /chat/users/{userId}/channels/{channelId}/members                inviteChannelMembers
DELETE /chat/users/{userId}/channels/{channelId}/members                batchRemoveUserChannelMembers
DELETE /chat/users/{userId}/channels/{channelId}/members/{identifier}   removeAChannelMember
```